Viktor noticed that his OAuth server's log had one grant for every single request Claude made. He had set access tokens to last only two minutes.

That lifetime is the cause. For an authorization server connected through Claude Tag's federated agent access, Claude exchanges a fresh token on each request whenever `expires_in` is under 5 minutes, over 1 day, or absent from the response. Viktor stops the pattern by returning an `expires_in` within those bounds.

While he is editing the token endpoint, he confirms the rest of the response. It must be a JSON body containing `access_token` and `expires_in`. The `token_type` field may be left out, but if his server includes it, the value has to be `Bearer`.